**I'm planning one shared fallback list in C# for both `claude-sonnet-5-5` and `claude-sonnet-5-6` traffic. What can go in it?**

Only `claude-sonnet-5` is allowed for both. In the array form of server-side refusal fallbacks, where you name the models that may serve a refused request, `claude-sonnet-5-5` may name only `claude-sonnet-5`. A `claude-sonnet-5-6` request may name only `claude-sonnet-5-5` and `claude-sonnet-5`. In the Anthropic C# SDK, a shared setting on the `client.Beta.Messages` call looks like this:

```csharp
Fallbacks = new([new("claude-sonnet-5")]),
Betas = ["server-side-fallback-2026-07-01"],
```

To use `claude-sonnet-5-5` as a fallback, give the `claude-sonnet-5-6` requests their own list. The feature is in beta and is documented only for the Claude API and Claude Models on Google Cloud (Anthropic managed).